`claude_plugin_archive_accessed` is a Claude Compliance API activity, returned by `GET /v1/compliance/activities`, that records the download of a version archive of a member-owned plugin. Such an archive contains that member's own files. Four string fields describe what was downloaded: `marketplace_id` is the member's personal marketplace that the plugin belongs to, `owner_user_id` is the member who owns the plugin, `plugin_id` is the plugin, and `plugin_version_id` is the version whose archive was fetched. The activity also carries an `actor`.